An email arrives at a small mechanical contractor: their proposal won. The project coordinator forwards the news to the team and asks Claude whether anything is left to do on this bid or whether it can be filed away.

Under the grant-rfp-writer skill in Anthropic's small-business plugin, the file stays open. When a grant or contract is awarded, the skill tells Claude to put three kinds of dates on the calendar: every reporting date, every drawdown deadline (for drawing on the awarded funds), and every renewal date. Each goes on with lead time. The skill's gotchas file contrasts this with celebrating the announcement and closing the file, and it explains the stakes: a missed grant report can cost the next award and sometimes claws back the current one.